One service account's membership in one workspace lives at /v1/organizations/workspaces/{workspace_id}/service_accounts/{service_account_id}. A DELETE there is answered with a `ServiceAccountRemoveResponse`, whereas a GET or a POST is answered with a `ServiceAccountWorkspaceMember`. In the Anthropic Python SDK the matching methods are `remove`, `retrieve` and `update` on `client.organization.workspaces.service_accounts`. They take `service_account_id` first and accept `workspace_id` only by keyword.

```python
# client is the SDK client; params holds keyword parameters
accounts = client.organization.workspaces.service_accounts
accounts.update(service_account_id, workspace_id=workspace_id, **params)
accounts.remove(service_account_id, workspace_id=workspace_id)
```